At the third board meeting in a row, a director asks Kwame, the chief operating officer of an insurer, how the company is using AI. The honest answer is uneven: the software team leans on it all day, while everyone else types in an occasional question. He wonders whether that split is peculiar to his company.

The foreword of Anthropic's Claude Cowork deployment guide, "Deploying Claude across your organization," describes the same gap to the team leaders it addresses. It says that AI has been on every board agenda for two years and that engineers are power users, yet most of the organization still uses AI like a chatbot. The foreword spells that habit out as "ask a question, get an answer, go do the work yourself." In that pattern the task itself stays with the employee, which is what Kwame sees outside engineering.